Tomoko manages staffing for an online furniture shop. A new billing group should be able to work a shared message box, one departing employee should lose access, and she wants to see who has it now.

In the Zoom Contact Center API, inbox access is granted to queues and to users through two parallel paths, listed in the Zoom plugin's reference in Anthropic's knowledge-work-plugins repository:

```
GET    /contact_center/inboxes/{inboxId}/queues   listInboxQueues
POST   /contact_center/inboxes/{inboxId}/queues   assignInboxQueues
DELETE /contact_center/inboxes/{inboxId}/queues   unassignInboxQueues
GET    /contact_center/inboxes/{inboxId}/users    listInboxUsers
POST   /contact_center/inboxes/{inboxId}/users    assignInboxUsers
DELETE /contact_center/inboxes/{inboxId}/users    unassignInboxUsers
```

Her developer sends a POST to `/queues` for the billing queue, a DELETE to `/users` for the departing employee, and both GETs for the current picture. Each path follows the base URL `https://api.zoom.us/v2`.